**Briefing: what the computer-use-best-practices agent can reach, and what checks it**

*Subject.* The computer-use-best-practices demo in Anthropic's claude-quickstarts repository is an instructional, macOS-only reference implementation. Its README strongly discourages running it outside a virtual machine, because the agent has full control of the mouse, keyboard and screen.

*Desktop and browser access.* Two tool groups are on by default. `enable_computer_use_tools` exposes `computer`, `computer_batch` and `open_application`, backed by pyautogui screen control. `enable_browser_use_tools` exposes `browser` and `browser_batch` on headless Playwright. Either group may be disabled, but not both. A browser-only run keeps the agent away from the desktop by disabling the `computer` tool:

```bash
CU_ENABLE_COMPUTER_USE_TOOLS=false python -m computer_use "..."
```

*File editing.* The `editor` tool, controlled by `enable_editor_tool` and also on by default, can view, create, str_replace and insert. It works only inside the per-run scratch directory, the same workspace that bash and python use. The toggle adds TODO.md guidance to the system prompt as well.

*Classifier coverage.* The README reports that the Claude API applies computer-use-specific safety classifiers only to requests that declare the Anthropic-defined computer tool. Prompt-injection detection on screenshot content is one of those classifiers. The demo's default configuration defines the `computer` tool itself, with an explicit schema, so its requests take the generic safety path.

*Responsibility under the default.* Protection against prompt injection then rests on the developer's own measures: the instructions in the system prompt, isolation in a VM, and monitoring. Setting `CU_USE_HOSTED_COMPUTER_TOOL=true` is the option the README gives for obtaining the classifiers.